Pasting each client's login token into a copy of the agent definition has left a bookkeeper for dog-grooming salons with dozens of nearly identical agents. Claude Managed Agents (beta) removes the need for the copies. The agent declares its Model Context Protocol (MCP) server, here the salons' appointment system, by name and URL only. Credentials live in vaults, which are collections of credentials registered once and afterward referenced by ID. Each session names the vaults it needs in `vault_ids`, so one agent can serve every salon with that salon's own credentials. With the Python SDK:

```python
session = client.beta.sessions.create(
    agent=agent.id,
    environment_id=environment.id,
    vault_ids=[vault.id],
)
```

The vault must hold a credential whose `mcp_server_url` refers to the same server as the agent's declared `url`; otherwise the connection is attempted unauthenticated. On Amazon Bedrock, AgentCore Gateways replace server URLs.